**TypeScript Implementation Guide (SDK v2)**

The TypeScript Implementation Guide (SDK v2) is a reference file of Anthropic's mcp-builder skill (anthropics/skills on GitHub) for building MCP (Model Context Protocol) servers with `@modelcontextprotocol/server`. It covers project setup and the server factory, and tool design with Zod 4 schemas. It includes a complete example serving stdio and Streamable HTTP, plus bearer auth, and it treats resources, prompts and notifications. A self-check script, a v1 → v2 translation table, migration steps and a quality checklist are also included. Existing `@modelcontextprotocol/sdk` projects have a separate v1 guide.